**Decision guide: Site Ranking or Platform Help in the Medidata connector for Claude?**

Two key use cases are available through the Medidata connector in Claude, Site Ranking and Platform Help, and Medidata plans regular additions to the functionality. The kind of question and the user's Medidata access determine which one applies.

| | Site Ranking | Platform Help |
|---|---|---|
| Question it answers | Which trial sites fit my enrollment goals? | How do I use a Medidata product? |
| Who has access | Subscribed customers of the Intelligent Trials/Study Feasibility application | All Medidata platform users |
| Further condition | Subscription access must match any queries | None beyond being a platform user |

**Choose Site Ranking during protocol or study planning.** It predicts which clinical trial sites align with enrollment goals. Suitable requests to Claude include:

- the top n predicted high-performing sites within a phase and indication of interest
- the top n sites under more granular criteria, such as age, eligibility and number of study arms
- the sites that rank in the top 25% for predicted performance on specified criteria

**Choose Platform Help when the question is about working with Medidata software.** Claude draws on the Knowledge Hub, Medidata's collection of product documentation and FAQs. Typical questions are "How do I configure edit checks for Rave EDC?", "How do I create a derived dataset in Data Connect?" and "When is the last release of Clinical Data Studio and what features did it include?"

Platform Help also fits when a Medidata procedure has to be reconciled with in-house rules, because its answers can be combined with an organization's own documents and policies. One example is asking how to import external lab data into Data Connect while staying aligned with the team's SOPs (standard operating procedures).